**Q: We run self-hosted Claude Managed Agents with the `gateway` provider and the `bedrock-invoke` format. Nobody has touched the streaming config. Are our model replies streaming or not?**

They aren't. The `gateway` provider's `streaming` setting, `inference.gateway.streaming`, is off by default for two formats: `bedrock-invoke` and `vertex-raw-predict`. With either format and the default left alone, replies arrive without streaming.

This decides which fix applies if only your long replies fail. For replies that don't stream, raise the read timeouts of your model gateway (the service that carries the server's model calls) and its proxies to match `limits.model_call_timeout`, which is 20 minutes by default. Turning off gateway buffering is the fix for the other case, where replies do stream.